# Decision guide: restricting extensions in Claude Code

Developers extend Claude Code with MCP (Model Context Protocol) servers, plugins, skills, agents, and hooks. Managed settings, the administrator's policy layer, offer a control for each route. Match your goal to the key.

**You want to control MCP servers.** Use `allowedMcpServers`, `deniedMcpServers`, `allowManagedMcpServersOnly`, `managedMcpServers`, or a deployed `managed-mcp.json` file. Between them, these restrict which servers users can add or connect to, deploy a fixed set, or give every user remote servers alongside their own.

**You want to control where plugins come from.**

| Goal | Key |
| :- | :- |
| Restrict marketplace sources that users add and install from | `strictKnownMarketplaces`, `blockedMarketplaces` |
| Reject CLI flags that sideload plugins, agents, and MCP servers for a single run | `disableSideloadFlags` |
| Block `command` plugin sources | `disableCommandPluginSources` |
| Allowlist the marketplaces whose plugins can be suggested in the terminal | `pluginSuggestionMarketplaces` |

**You want no customization from user or project sources.** `strictPluginOnlyCustomization` blocks skills, agents, hooks, and MCP servers from those sources. When it locks skills, the skills developers enable on claude.ai stop syncing too.

**You want to stop claude.ai sync.** Turning off your organization's **Plugins and skills** setting on claude.ai ends syncing of both kinds, and Claude Code v2.1.273 or later also removes what it already synced. To keep that setting on and stop terminal sessions from downloading either kind, set `syncClaudeAiSkills` or `syncClaudeAiPlugins` to `false`.

**You want to limit hooks.** `allowManagedHooksOnly` restricts which hooks run, and `allowedHttpHookUrls` restricts the URLs of HTTP hooks.